Felix is preparing a one-page cheat sheet for colleagues at a travel agency. They want to know exactly what to type to find the company's brand materials, turn them into rules, and write with those rules.

The Brand Voice plugin in the Claude marketplace provides three commands for these tasks:

```
/discover-brand
/generate-guidelines
/enforce-voice
```

`/discover-brand` searches connected platforms for brand materials and produces a discovery report. `/generate-guidelines` generates brand voice guidelines from documents, transcripts, discovery reports, or any combination of these. `/enforce-voice` applies brand guidelines to content creation. The first two commands fit together, because a discovery report is both the output of `/discover-brand` and an accepted input to `/generate-guidelines`. Felix can also note that documents or transcripts are accepted inputs for guidelines as well.